**Design note: mapping Anthropic's outbound traffic to address ranges**

Our network restricts which sources may connect to it, so we need to know where each kind of Anthropic traffic comes from. "Outbound" here is Anthropic's term, taken from its own point of view: these are the addresses it connects from to reach our systems, while "inbound" addresses are those we connect to. Anthropic keeps both sets fixed and doesn't change them without notice, although some traffic uses other addresses.

**Range structure.** `160.79.104.0/21` carries a mix of traffic. `153.61.208.0/20` divides into `153.61.208.0/21` and `153.61.216.0/21`. Allowing the `/20` admits both halves, and allowing only `160.79.104.0/21` admits neither.

| Traffic | Possible source ranges |
|---|---|
| Git hosts, connectors, webhooks, inference hooks, encryption key services, identity federation, OpenTelemetry trace deliveries, Claude Tag's connected services | `160.79.104.0/21` or `153.61.216.0/21` |
| File downloads | `160.79.104.0/21` or `153.61.208.0/21` |

A given kind of traffic can use either range in its row, so each system must accept both. The table is also incomplete, since it doesn't list every kind of traffic.

**Decision.** We allow `160.79.104.0/21` and the full `153.61.208.0/20`, which avoids maintaining a different half of the `/20` for each system.

**Separate case.** Claude's hosted browser uses the addresses published under `Claude-Agent` at claude.com/.well-known/sail. That list can change over time, so a copy taken once may go stale, and we track it apart from the fixed ranges.